A high school history teacher types one request into an AI tool, reads the reply, and then either accepts it whole or closes the window. About half the time she ends up writing the worksheet herself.

Claude Academy's "AI Fluency for K-12 Educators" course offers a different pattern of work, the Description-Discernment loop. It is a tight cycle with four beats. The person describes what they want. The model responds. The person discerns what is useful in that response. Then the person describes again, more sharply than before.

For the history teacher, the first reply is therefore material to judge and build on. If the worksheet's questions are useful but the background passage runs too long, she has discerned something specific, and her next description says to keep the questions and cut the passage down.